**Choosing a SMART v2 scope for a task**

A backend service that must read and search every FHIR resource type requests `system/*.rs`. For full CRUD plus search on the Encounters a user is able to access, the scope is `user/Encounter.cruds`. An app limited to the current patient asks for `patient/*.rs` to read and search all of that patient's resources, or `patient/Observation.rs` for Observations alone. Each string follows SMART v2 syntax for SMART on FHIR, as listed in `smart-auth.md`, part of the fhir-developer skill in Anthropic's Claude for Healthcare plugin.